**Claude Code Q&A: remote MCP servers and OAuth**

*I thought OAuth for remote MCP servers in Claude Code was added only for HTTP ones, with SSE left out. Is that how it went?*

No, it covered both. Claude Code 1.0.27 gave remote MCP servers OAuth support, and the release note names SSE and HTTP together. The same version added support for Streamable HTTP MCP servers and made it possible to @-mention MCP resources, meaning you could reference them with `@` in a prompt. One related piece came later: support for MCP OAuth Authorization Server discovery was added in version 1.0.35, after the OAuth support of 1.0.27.